**If the tier our new hires are supposed to get is full, Claude for Government just drops them into the next tier with space, doesn't it?**

It doesn't. When someone joins a Claude for Government organization and their designated seat tier is full, they get no seat, even if another tier has a free one. This holds for both kinds of designated tier: the one a directory group of theirs is mapped to, and the one marked **New members start here** on the Tiers page. The rule that looks for a tier with a **Limit**, a free seat and the lowest **Sort order** is used only when no mapped or marked tier applies to the person. Someone new from your directory who is blocked by a full tier isn't added to the organization yet.